In a real estate listing tool, Claude fills in a form through a tool call with a long `description` argument. The stream goes quiet for a while, then many small events arrive together. The developer suspects a stalled connection and considers restarting the request whenever events pause.

The pause matches the default behavior of the Claude Messages API. When streaming a `tool_use` block, which holds Claude's tool call, the API buffers each key and value in `input` until it is complete. It then emits them as multiple `content_block_delta` events with chunked partial JSON. As a result, there might be delays between streaming events while the model generates a value.

A restart would throw away work in progress. The listing tool can show a waiting indicator while the block is open, then collect the chunks when they come.